`models`, a field on entries from Claude Platform's Rate Limits API, works as a lookup table from model string to rate limit group. It lists every model ID and alias that counts against the group, covering dated IDs such as `claude-sonnet-4-5-20250929` and undated aliases such as `claude-sonnet-4-5`. Any model string that you pass to the Messages API is found in exactly one `model_group` entry. The list is confined to models that your organization has access to.